**Where the Linear key is added to Claude's requests**

Admins connecting Linear to Claude Tag may ask at what point the Linear API key gets attached when Claude files a ticket or posts a status update. The injection happens outside the sandbox, at the network boundary. For the Linear connector in Claude Tag, the component that performs this injection is called the Agent Proxy.